**Sequence of a review: where the user makes choices**

This timeline follows the opening of the workflow in vendor-agreement-review, a skill in the commercial-legal plugin of Anthropic's anthropics/claude-for-legal repository, and marks the points where options are put to the user. The order is Orient, Deal-breaker check, then Term-by-term comparison against the team playbook at `~/.claude/plugins/config/claude-for-legal/commercial-legal/CLAUDE.md`.

**During Step 1, if the master services agreement (MSA) shows no value.** Claude is told to present three ways forward. The preferred one is for the user to paste the Order Form value, which then serves both routing and the memo. Alternatively, the user says whether the deal lies above or below the escalation threshold, and the memo flags that routing rested on this without an annual contract value (ACV) in hand. The third choice sends the review to the higher approver regardless.

**Also during Step 1, if a data processing agreement (DPA) is incorporated by URL.** The user is offered a handoff to `/privacy-legal:dpa-review`, provided the privacy-legal plugin is installed, or an inline fetch and read. The skill says the dedicated review catches subprocessor, standard contractual clause (SCC) and breach-notification issues that vendor-agreement-review only flags at the gate.

**At Step 2, if the playbook's "one thing" is in the contract.** This deal-breaker is checked first. The memo then carries a "⛔ DEAL-BREAKER PRESENT" block that identifies the contract section as a hard no and lists two recommendations:

```markdown
- [ ] Push back — propose [specific alternative language]
- [ ] Walk — if counterparty won't move, we don't sign
```

The block adds that the detailed review is provided for completeness and is moot unless the deal-breaker is resolved.

**At Step 3.** Each playbook category is compared with its contract section. If the inline route was chosen for the DPA, that reading comes before the data-protection analysis is completed.